# Questions from a first week with Claude Cowork

**What should I set up so that Claude knows my situation from one task to the next?**
Claude Cowork has two tools for this, and you put both in place deliberately. Global instructions apply to all Cowork sessions. Projects are workspaces where Claude automatically builds memory from the conversations you have in them.

**Which one comes first?**
Global instructions are the usual starting point. Most people add projects later, once they notice work that recurs.

**Where do I type global instructions?**
In Claude, open Settings, search for "instructions" and select "Instructions for Claude". Write your brief there and save.

**My Settings also show a field called "Global instructions". Which field is correct?**
When that separate field is listed, it is the one to use for Cowork tasks.

**How do I create a project?**
Click Projects in the sidebar, click New project, and choose a starting option.

**What are the starting options?**
There are three, and the choice depends on where your materials are. "From scratch" gives you an empty project that you fill with instructions and context as you go. Starting from an existing folder on your computer makes that folder the project's working directory. Starting from an existing project, one that you built up in conversations with Claude, carries its instructions and knowledge over.

**What if I point the project at the wrong folder?**
Change it. A Cowork project's working folder can be changed at any time, and so can its instructions and its connectors.